Vault webhooks in Claude Managed Agents (beta) number seven: `vault.created`, `vault.archived`, `vault.deleted`, `vault_credential.created`, `vault_credential.archived`, `vault_credential.deleted` and `vault_credential.refresh_failed`. They cover vaults and the credentials that vaults hold. Archiving a vault also emits a `vault_credential.archived` event for each underlying credential, and deleting a vault likewise emits a `vault_credential.deleted` event for each one.